Picking a model in Claude Code starts from the kind of work at hand. For most coding, staying on the default is fine, and on most plans and providers that default is Claude Opus. If the work is routine and you want to pay less for it, Sonnet is the cheaper option. Simple jobs delegated to subagents (helpers that Claude hands tasks to) suit Haiku. Anyone who wants Claude Fable 5.2 gets it by typing `/model fable`.